**Verifying HIPAA coverage in the desktop app**

To see whether Claude Desktop has local HIPAA coverage in an Enterprise organization, quit and reopen the app, then check the title bar. Mac users need the sidebar open for the indicator to be visible. What should appear is a label reading "HIPAA configured". Its presence doesn't prove that the organization has applied the unified HIPAA configuration, since the Claude Desktop check covers only the local side.